**Q: I added a `package-lock.json` to pin my MCP server's npm packages, and now the Claude plugin directory blocks one of my skills. How are those even related?**

Pinning npm packages with a lockfile, which is an option for organizations with Verified status, brings a rule about pre-approved tools. In such a plugin, the `allowed-tools` setting in skills and commands must be limited to these four:

- Read
- Grep
- Glob
- LS

Any other tool listed there makes validation in the developer portal block the plugin with **Pre-approved tools are limited beside a dependency install**. Go through every skill and every command in the plugin folder, remove the extra tools from `allowed-tools`, and select **Validate** again. To avoid a package install entirely, ship the code in the plugin as source or as a bundled file.